**Q: Hi! I want to add the memory tool, and my handler needs to recognize when the model calls it. Should I match on the long dated string or something else?**

Match on `memory`. In the Claude API beta Messages endpoint (POST `/v1/messages`), the memory tool is defined with two required fields, `type: "memory_20250818"` and `name: "memory"`:

```json
{"type": "memory_20250818", "name": "memory"}
```

The dated string `memory_20250818` is the definition's `type`. The `name` is how the model calls the tool, and it is the name that shows up in `tool_use` blocks, the content blocks that represent tool calls. A handler that routes tool calls by name should therefore look for `memory`. The remaining fields on this definition are optional.